Tracking who gained or lost a role such as "skill:viewer" or "plugin:viewer" on a resource is possible through the Claude Compliance API at `GET /v1/compliance/activities`. Each such entry can give the role in `role`, the resource in `resource_id`, its kind in `resource_type` (examples are "chat_project", "skill" and "plugin"), and the grantee in `target_id`, `target_type` and `target_email`. Any of these six fields can be missing or null. Grants arrive with the type `role_assignment_granted`, and revocations arrive as `role_assignment_revoked`.